**Q: Here's my worry. If Claude builds playbooks out of our old incident threads, a bad thread could trick it into paging the wrong people. Does Anthropic's oncall-kit do anything about that?**

It does, at the review gate that closes Phase 1 (Mine). The `oncall-setup` skill has Claude post a standalone checklist of every routing-tree handle and every correlation-row action target, meaning anyone who could ever be @-mentioned or paged. The routing tree is the escalation map proposed for `ONCALL.md`, and correlation rows are the mined "if you see X and Y, it means Z" entries in the playbooks. Each handle or target gets its own line for individual confirmation. The skill's reasoning is that these are the rows "a poisoned or mistaken mining pass would weaponize", so they get checked one by one instead of skimmed inside 40 drafts.